**Switching on screen control in Claude Code**

Claude cannot operate desktop apps from the Claude Code CLI until the capability is enabled, because it starts out off. From an interactive session on macOS 14 or newer, in any project where it is listed as disabled, run:

```text
/mcp
```

Pick the relevant server from the list, choose **Enable**, and answer **Turn on** should the question **Turn on computer use?** appear. The entry to pick is the built-in MCP server named `computer-use`. Team and Enterprise plans, where it is a public beta, also need v2.1.336 or later and an Owner's activation.